**What kind of prompt do I give Claude.ai to get a responsive layout, and what comes back?**

A plain description of the layout is enough, according to Anthropic's article "Build responsive web layouts" (October 10, 2025). One sample request is "Build a navigation that collapses to hamburger menu under 768px". The article says Claude.ai returns working code with proper viewport meta tags, mobile-first CSS and semantic HTML structure, which the developer adapts to the project. For its example request, a product landing page with a fixed header, hero section, three feature cards and footer, the article says the generated code includes comments explaining breakpoint choices and layout decisions. An excerpt:

```css
/* Desktop: 3 columns */
@media (min-width: 1024px) {
  .feature-grid {
    grid-template-columns: repeat(3, 1fr);
    padding: 4rem 2rem;
  }
}
```